The `/pdf-viewer:annotate` command in Anthropic's PDF Viewer plugin gives Claude three tips about batches of annotations. Related annotations are to be grouped in one `interact` call. Each batch is to end with `get_screenshot`, so that the user sees the result. Proposals are to stay small, at 3–5 annotations per batch, so that review is easy.